**Q: Code review flagged my mapping of teams to `slch_` IDs as fragile. Those are the IDs the API hands out, so what's wrong with them?**

Your reviewer is right: they can change. The Claude Tag API (beta, Claude Enterprise organizations only) gives a channel or workspace a different `slch_` or `slws_` ID after removal and a new setup, and a channel's record can also be replaced from claude.ai. The old ID then returns `404`.

Key the mapping by Slack's own IDs, which a channel object holds under `slack` as `workspace_id` and `channel_id`. With those you can look the channel up again by calling List Slack Channels with `slack_workspace_id` and `slack_channel_id`, then use the `slch_` ID from that result.